When staff at an investment firm prompt Claude one task at a time and use connectors to reach their own tools, the firm is at the start of its AI maturity. Progress from there depends on senior people, who record the team's methods in the form of skills. Anthropic's guide "The AI Investment Firm" names this first level of its AI maturity curve "Individual tasks".